To get a personal list of what may go to an AI tool, a scientist can start a prompt with "I'm a [your role] and my work focuses on [your research area]" and have Claude list likely materials, labeling each as share, change first, ask first or don't share. Since Claude has no knowledge of the institution's policy, the scientist corrects the draft and labels doubtful items "ask first". The downloaded result is the "sharing rules" file from AI Fluency for Scientists (beta) on Claude Academy.